The Primary Owner of a Claude Enterprise organization applied the HIPAA configuration ten minutes ago. A data engineer in the middle of a long Claude Code session sees nothing different, and the IT team wonders whether everyone has to stop working.

Nobody is required to restart. A running Claude Code session that's in use picks up the configuration within about an hour without a restart, so ten minutes of no change is within the expected window.

For anyone who needs the result now, such as the administrator verifying a managed computer, restarting is the quick route. Quit any running session, open a terminal, and run:

```bash
claude
```

On restart, Claude Code fetches the configuration right away. Entering `/status` afterward should show `HIPAA` on the `Organization configuration` line of the **Status** tab.